**Replacing a guessed ceiling with the real numbers**

A city's building department runs a permit pre-check service, and its developer, unsure how fast the backend may call out, hard-coded a cap of 100 requests per minute for everything. Applicants now wait in a long queue every Monday morning.

The service runs on Claude Managed Agents, which is in beta (beta header `managed-agents-2026-04-01`) and has two endpoint limits, each set for the organization. Create endpoints, such as those for agents, sessions, and environments, allow 300 requests per minute. Read endpoints, such as retrieve, list, and stream, allow 1,200 requests per minute.

The developer can swap the guessed cap for two limiters, one keeping creates within 300 and one keeping reads within 1,200. Those two numbers are not the whole budget, because the organization's spend limits and usage-tier rate limits also apply.